Priya runs an online yoga studio and wants live classes to appear inside her own app, in her own colors and layout, but she has no wish to build servers that carry video. She wonders whether both goals can be met at once.

The partner-built Zoom plugin in Anthropic's knowledge-work-plugins GitHub repository has a use-case guide for this, titled Custom Video. The plugin is a Claude plugin for planning, building and debugging Zoom integrations. Its guide describes using the Zoom Video SDK to create custom video applications with the developer's own UI, branding and user experience, powered by Zoom's infrastructure. Priya's developer would design every screen and control, while Zoom's infrastructure runs underneath. The guide names one skill as needed for the work: zoom-video-sdk, marked as primary.